Amara is a startup's only infrastructure person, and she is trying Claude Code on Amazon Bedrock for the first time. She typed in a model identifier, sent a prompt, and got back the error "on-demand throughput isn't supported". Retrying changes nothing.

The remedy is to change how she names the model: Claude Code needs it specified as an inference profile ID. Inference profiles are Amazon Bedrock resources that can be used for cross-region access, and their IDs look like `us.anthropic.claude-sonnet-4-5-20250929-v1:0`.

To see which IDs her region offers, Amara runs this AWS CLI command, which needs the `bedrock:ListInferenceProfiles` permission:

```bash
aws bedrock list-inference-profiles --region your-region
```

She then starts Claude Code with an ID from that list, for example:

```bash
claude --model us.anthropic.claude-sonnet-4-5-20250929-v1:0
```

She can also switch with `/model` inside a session.